**Cleaning up our betas list. Safe to delete `interleaved-thinking-2025-05-14`, or will tool loops lose their reasoning steps?**

Delete it for requests that use adaptive thinking. Interleaved thinking means Claude thinking between tool calls, and adaptive thinking (`thinking.type` `"adaptive"`, available on models such as Claude Opus 4.6 and Claude Sonnet 4.6) includes it with no beta. Thinking between tool calls is always possible in that mode.

The beta belongs to extended thinking, the Claude API mode set with `"enabled"` and `budget_tokens`, where interleaving came through a beta and only on certain models. Removing `interleaved-thinking-2025-05-14` is therefore a standard step in the migration. "Always possible" isn't a promise of thinking at every step, since adaptive thinking happens when the request calls for it.